**Q: I added `anthropic-java-bedrock` to Gradle. Now where does Bedrock get wired in, and how do I print just the reply text?**

In the Java SDK, Claude in Amazon Bedrock (the `bedrock-mantle` endpoint) plugs in as a backend. Import `BedrockMantleBackend` from `com.anthropic.bedrock.backends` and hand it to the regular client builder:

```java
AnthropicClient client = AnthropicOkHttpClient.builder()
    .backend(BedrockMantleBackend.fromEnv())
    .build();

Message message = client.messages().create(
    MessageCreateParams.builder()
        .model("anthropic.claude-opus-5-5")
        .maxTokens(1024)
        .addUserMessage("Hello, Claude")
        .build()
);

message.content().stream()
    .filter(ContentBlock::isText)
    .findFirst()
    .ifPresent(block -> IO.println(block.asText().text()));
```

The reply is a set of content blocks. Filtering on `ContentBlock::isText` and calling `findFirst()` yields the first text block, and `block.asText().text()` gives its string. `fromEnv()` finds the region through the default AWS Region provider chain. The model here is Claude Opus 5.5.